Imagine an application that sends both deep analysis jobs and quick lookups to Claude. It can keep the same model for both and vary only how much that model spends. The analysis jobs get more tokens and therefore more capability, while the lookups accept a little less capability to come back faster and cheaper. On Claude Platform, the setting that makes this per-request trade on a single model is called effort.